# How to Run the Hello World Zoom App on Your Own Machine

The Zoom plugin, a Claude plugin for planning, building and debugging Zoom integrations in the anthropics/knowledge-work-plugins repository, includes a quick start in its zoom-apps-sdk skill. The quick start builds a Hello World Zoom App with an Express backend and an SDK frontend. It requires Node.js 18+, an ngrok account (the free tier works) and a Zoom Marketplace app of type "Zoom App".

Getting the project running locally takes five steps:

```bash
# 1. Install dependencies
npm install

# 2. Start ngrok tunnel
ngrok http 3000

# 3. Copy the https URL (e.g., https://abc123.ngrok.io)

# 4. Update .env with ngrok URL
# ZOOM_APP_REDIRECT_URI=https://abc123.ngrok.io/auth

# 5. Start server
npm run dev
```

Steps 1, 2 and 5 are commands, while steps 3 and 4 are done by hand. The tunnel in step 2 points at port 3000, which is the port the Express server listens on when no `PORT` variable is set. In step 3 you copy the https address that ngrok provides. The `abc123.ngrok.io` hostname above is only a placeholder for your own.

Step 4 edits the `.env` file, which holds the project's environment variables. Set `ZOOM_APP_REDIRECT_URI` to the https ngrok address with `/auth` on the end, and do this before starting the server. The `/auth` path matches the server's OAuth callback route, which exchanges an authorization code for tokens.

Once the server is up and the app has been configured in the Zoom Marketplace, the local test happens inside the Zoom client: find your app's name in the sidebar and click it to open the app.